`aws configure export-credentials` is the second remedy, after upgrading to the latest SDK, for a Claude Managed Agents client on Amazon Bedrock (beta) that can't get your IAM role's credentials. It needs AWS CLI version 2. Substitute your profile's name for `my-profile`:

```bash
eval "$(aws configure export-credentials --profile my-profile --format env)"
```

The profile's credentials are now loaded into that shell, where they take priority over `AWS_PROFILE`. Once they expire, rerun the command and restart your program.